**Q: New versions usually mean bigger bills, so I've held off on Claude Fable 5.2. How much more is it than 5.1?**

It costs less. In USD per MTok (million tokens), Claude Fable 5.2 is priced at $8 for base input, $40 for output, $10 for 5-minute prompt cache writes, $16 for 1-hour prompt cache writes and $0.20 for cache hits and refreshes. Claude Mythos 5.2, a limited-availability model, has the same five rates.

Claude Fable 5.1 and Claude Mythos 5.1 charge $10, $50, $12.50, $20 and $0.25 for those categories, so each 5.2 rate is 20% lower. All five 5.2 rates also undercut Claude Fable 5 and Claude Mythos 5, where cache hits cost $1 per MTok.